The clinical-trial-protocol skill in Anthropic's life-sciences GitHub repository writes Section 8 of a clinical study protocol, titled "Study Assessments and Procedures," during its Step 4 subskill. The instructions for that step are in `references/04-protocol-operations.md`, which sets a target length of 800 lines for Section 8. Within it, 8.1 Efficacy Assessments is allotted 100 lines, 8.2 Safety and Other Assessments is allotted 200 lines, and 8.3 Adverse Events and Serious Adverse Events is allotted 300 lines.